On Fridays, Hannah, a school principal, opens next week's calendar and clicks into each event, jotting down what she needs to know and what she wants to cover. With parent meetings, staff check-ins and a board session, the list takes most of an hour.

The /start skill in the Productivity plugin for Claude Cowork does this pass for her. It walks next week's calendar and writes a context-and-agenda brief for each meeting. Hannah adds the plugin, adds a connector for each tool she wants Claude to use, sets a folder for the week as her working folder, and runs:

```
/start
```

She gets a brief per meeting. The skill is meant as a starting point, so she can later edit /start with her feedback until the briefs follow her own practices.